Workspace-level spend and rate limits protect the workspaces of a Claude API organization from overuse. They cannot lift the organization's own limits. Two platform restrictions apply. Claude Platform on AWS offers no per-workspace rate limit configuration. Spend limits are unavailable for the default workspace on Claude Platform on AWS and also on Claude Models on Google Cloud (Anthropic managed).